Stream-handling code that expects every Claude Managed Agents event to have a dotted `{domain}.{action}` type, its own `id`, and a `processed_at` value will meet two exceptions after opting in to event deltas (beta). Those properties describe persisted events like `session.status_running`. The exceptions only point at another event, carrying the `id` of whatever they preview and no identifier or processing time of their own. Their names are `event_start` and `event_delta`.